**I assumed Perseus Vault just piles up memories forever and treats them all the same. Is there any lifecycle to what it stores?**

There is one. The Claude marketplace listing for Perseus Vault, a plugin that gives Claude durable memory across sessions, describes what it calls an agent-first design. That design centers on an entity lifecycle, where entities are the items that the vault stores, searches and links. The lifecycle includes three named mechanisms: Ebbinghaus decay, auto-promotion and archiving. So the assumption of a flat, unchanging pile does not match the product's description, and "agent-first" is the listing's own label for this approach.